**Bucket marked unhealthy, no storage webhook, no email from Anthropic. Could something outside the bucket explain the silence?**

Two cases with organization webhooks (beta, Claude API) are worth knowing.

First, if customer-owned storage buckets at several organizations, yours included, start failing on the same day, you might miss `external_storage.failed`, `external_storage.recovered`, and the emails. `status.healthy` is usually `false` then.

Second, your default workspace's encryption key may have failed. If that key encrypts your webhook endpoint's name, description, or signing secret, you might miss every event until the key works again. `status.healthy` stays up to date in this case.

To read the field, call the Admin API's `GET /v1/organizations/external_storage/{external_storage_id}` with `anthropic-beta: efs-2026-10-01`.